# How to store an API secret as an environment variable credential (Claude API, beta vaults)

An `environment_variable` credential keeps a secret in a vault and has it substituted into a Managed Agents agent's outbound requests. Create one with `POST /v1/vaults/{vault_id}/credentials` by filling in the `auth` object as follows.

1. **Name the variable.** Set `secret_name` to 1–255 characters that match `^[A-Z_][A-Z0-9_]*$`. Uppercase letters, digits and underscores are allowed, and the first character can't be a digit. Choose it carefully, because the name is immutable once the credential exists.
2. **Supply the secret.** Put it in `secret_value`, which takes 1–4096 characters and no control characters. The field is write-only and never comes back in a response.
3. **Set the destinations.** The `networking` object is required too. With type `"limited"`, list as many as 16 hosts in `allowed_hosts`. An entry is a bare hostname such as `api.example.com`, an IPv4 address such as `192.0.2.1`, or a wildcard such as `*.example.com`. Leave out URLs, ports, paths and IPv6 addresses, since none of them is accepted.
4. **Choose the part of the request, if needed.** The optional `injection_location` has two optional booleans. `header` covers the placeholder (the stand-in that the secret replaces) appearing in a request header value, and `body` covers it appearing in the request body.

```json
{
  "auth": {
    "type": "environment_variable",
    "secret_name": "WEATHER_API_KEY",
    "secret_value": "example-secret",
    "networking": {
      "type": "limited",
      "allowed_hosts": ["api.example.com", "192.0.2.1"]
    },
    "injection_location": { "header": true, "body": false }
  }
}
```

With this body, substitution happens in header values of requests to those two hosts.